**Worked example: a restock email with Email Design & Copy - Automations.app**

Suppose an online shop wants to tell customers that a sold-out product is available again. It uses Email Design & Copy - Automations.app, a Claude marketplace plugin that combines email design, email copy and an email writer in one pack.

**Inputs.** The shop provides its website URL. A brand kit is optional, so the shop may include one or leave it out. The plugin uses this starting point to create subject lines, preheaders (inbox preview text), calls to action and responsive email HTML.

**Building the email.** Restocks fall under the `design-promo-email` skill, along with ecommerce sales, product launches, seasonal campaigns, discounts and product announcements. The listing says that this skill builds branded HTML with accurate offers, product imagery and clear calls to action.

**Reviewing it.** The shop then runs `qa-email-html`, which sends nothing. Its review covers responsive layout, Outlook fallbacks, accessibility, broken or unsafe links, asset handling, copy consistency, the preheader and marketing footer readiness.

**Deciding where it goes.** The shop can stop here, because the plugin supports standalone design and copy drafts. It can also have custom HTML prepared for Poptin. That route uses `prepare-poptin-campaign`, which acts only after the user opts in and which works from approved email HTML and copy to make a Poptin Campaign import package. If the shop has a Poptin MCP (Model Context Protocol) connection, the skill verifies whether that connection supports the draft action requested.